**Finding code that drives a desktop for Claude**

Something has to take the screenshots and move the mouse when Claude uses the computer use tool through the Python or TypeScript SDK. In the beta computer toolset, that component is the driver, and you supply it. Look at partner integrations first and begin from one of their drivers. Developers who decide to build their own can study a small VNC-based sample, written in both languages and not meant for production. It lives in the claude-quickstarts repository under the name `computer-toolset`.